A team building on Claude Managed Agents might look for a way to let Claude view a desktop and click or type in it. The feature that does this on Claude Platform is the computer use tool (`computer_toolset_20260801`), and at present Managed Agents does not include it. To use it, the team declares the toolset in a Messages API request and runs Claude's calls in its own environment.